Marek maintains an internal chatbot for a logistics company, built on the Claude Agent SDK in Python. Dispatchers keep asking where last Tuesday's conversation went, so he has started writing a script that crawls `~/.claude/projects/` and splits the log files line by line.

He can stop there. The Claude Agent SDK already writes every conversation to a JSONL transcript on disk, and it ships session management functions that read those transcripts back and organize them. A session is one stored conversation. With these functions, available in `claude-agent-sdk` v0.1.51 and later, Marek can build the history sidebar without a transcript parser and without walking the directory by hand.

```python
from claude_agent_sdk import list_sessions

PROJECT_DIR = "/srv/dispatch-bot"  # the cwd his query() calls use
for s in list_sessions(directory=PROJECT_DIR):
    print(s.session_id[:8], s.summary)
```

Each entry becomes one row in his sidebar.